Creating a powerful API credential just to register one URL feels excessive to the founder of a small genealogy app. She wants alerts about her company's storage bucket and encryption key, and would rather click through a form.

The Claude Console offers one for organization webhooks, a beta feature of the Claude API. On the Webhooks page at `platform.claude.com/settings/webhooks`, the **Organization** tab manages endpoints for encryption key events and customer-owned storage events, in place of the Admin API. It requires the `admin` organization role. The page displays the signing secret, which her receiver uses to verify deliveries, a single time: when the endpoint is created or when its secret is replaced. She should have a secure place ready to store it. Replacing a lost secret makes the old one stop working at once.